# Review: a provisioning plan for Linux hosts that run Claude Desktop Code sessions

The plan under review prepares Linux SSH hosts for the sandbox that limits shell commands in Claude Desktop Code sessions:

```bash
# 1. Install bubblewrap and socat together
# 2. As the admin, test on behalf of a developer
sudo -u dev1 bwrap --unshare-user --unshare-net --dev-bind / / /bin/true
echo $?
# 3. Done
```

**Step 1: split the installation.** With both packages in place, any user for whom `bubblewrap` can't start has every sandboxed shell command fail. Install `bubblewrap` by itself, confirm that it starts, and add `socat` only after all checks pass. Note in the plan that until then, shell commands run unsandboxed unless a setting requires the sandbox.

**Step 2: drop `sudo`.** The check has to run from a real sign-in as a user who runs sessions. Root is excluded, as is switching to the user with `su` or `sudo`.

**Step 2: one login may not be enough.** Where logins map to different SELinux users, test one login per mapping. SELinux can prevent `bubblewrap` from starting for a confined SELinux user such as `staff_u` or `user_u`, even with user namespaces allowed. In that case `socat` should not be installed.

**Step 3: account for Ubuntu.** From Ubuntu 24.04 onward, AppArmor can block the sandbox despite both packages being installed, leaving shell commands failing or unsandboxed. An AppArmor profile for bubblewrap allows the sandbox on 24.04. On 26.04, Ubuntu's own bubblewrap profile can displace the one you added after any reboot or AppArmor reload, and the failures return.